A developer of an invoice-sorting tool wants deployments only when someone pushes to main. She planned to compare GitHub's token subject against a fixed string.

In the Anthropic Terraform provider on the Claude API, an `anthropic_federation_rule` defines which workflow runs may act as a service account. Matching claims suits her goal better, because GitHub Actions writes the subject in more than one format. This rule references an issuer, service account and workspace defined elsewhere in the configuration:

```hcl
resource "anthropic_federation_rule" "deploy" {
  name      = "invoices-deploy"
  issuer_id = anthropic_federation_issuer.github.id
  match = {
    claims = {
      repository_id       = var.github_repository_id
      repository_owner_id = var.github_repository_owner_id
      ref                 = "refs/heads/main"
      event_name          = "push"
    }
  }
  oauth_scope = "workspace:developer"
  target = {
    service_account = { service_account_id = anthropic_service_account.ci.id }
  }
  workspace_id = anthropic_workspace.invoices.id
}
```

The two ID variables are strings holding numeric GitHub IDs. The `ref` and `event_name` claims limit the rule to runs started by a push to main.